A developer at an architecture firm is scripting an inventory of the logins that Claude uses from Slack, including which URL paths each login is sent to. The path column fills in for most credentials, but the script can't find paths for one that is read-only.

With Claude Tag, a read-only credential's paths appear only in claude.ai. The usual way to get a Bundle credential's current path text is to read the credential, but that doesn't supply the paths of a read-only one. The Activity Feed can't fill the gap either: rule events such as `ccr_agent_proxy_rule_updated` never hold the text of a path prefix or path pattern. The inventory can mark that row "see claude.ai", and someone can look the paths up there. The Claude Tag API is a beta that only Claude Enterprise organizations can use.